JSON-RPC is the message encoding used by the Model Context Protocol (MCP). Under specification revision 2026-07-28, JSON-RPC messages MUST be UTF-8 encoded. The requirement concerns the messages themselves, so it holds on the standard stdio and Streamable HTTP transports, and implementers of custom transports must likewise preserve the JSON-RPC message format.